The head of accounting at a market-making firm has two requests for Claude: split the pooled lots out wallet by wallet, and show the queue behind the firm's short positions.

Neither can be done through the tres-cost-basis skill in the TRES Finance plugin for Claude Code. According to the skill, per-wallet reallocation is a two-phase process, going from a unified inventory to a per-wallet split. It is an internal backend operation triggered by org settings and is not directly callable via API.

Short position tracking, called the loan queue, is configured at the org-settings level and computed automatically. No direct API exists to view or manipulate it.

In both cases the skill has Claude point him to the TRES Finance dashboard or suggest exporting the relevant cost basis report for offline analysis.